**Q: I've got a rough idea for a Claude skill but I'm not sure it's shaped right. Can Claude help before it writes anything?**

Yes. A skill is a set of written instructions that Claude opens when a job matches it, and Claude can help you scope one first. Claude Academy's AI Fluency for Scientists (beta) course gives this prompt:

```
I want to make a skill. Here is what I want it to do: [the skill you want]

Help me scope it, so that it is useful, a good use of what you can do, and verifiable. Don't make the skill yet.
```

Replace the bracketed text with your description; a sentence or two is enough. Treat what comes back as advice. You know your work better than Claude does, so push back wherever you disagree with its suggestions.